Ingrid is writing a validator for her team's servers. One check inspects the reply to "which address patterns do you offer?", and she must decide which missing keys count as errors and whether unknown keys should fail.

Under the Model Context Protocol (MCP), version 2026-07-28, that payload is a `ListResourceTemplatesResult`, returned for a `resources/templates/list` request:

```
interface ListResourceTemplatesResult {
  _meta?: ResultMetaObject;
  resultType: string;
  nextCursor?: string;
  ttlMs: number;
  cacheScope: "public" | "private";
  resourceTemplates: ResourceTemplate[];
  [key: string]: unknown;
}
```

Her validator requires `resultType`, `ttlMs`, `cacheScope` and `resourceTemplates`, the last being an array of `ResourceTemplate`. It lets `nextCursor` and `_meta` be absent, because both are optional, and it accepts extra keys, which the final line of the interface allows. These checks apply to servers on 2026-07-28. Servers on earlier protocol versions do not include `resultType`, and clients MUST read its absence as `"complete"`.